**Where log-leave writes its entries**

The log-leave skill in Anthropic's employment-legal plugin (claude-for-legal repository) records each new employee leave in a file called the leave register, at this path:

```
~/.claude/plugins/config/claude-for-legal/employment-legal/leave-register.yaml
```

Entries follow the leave register format defined by the plugin's leave-tracker agent. If the file doesn't exist yet when a leave is logged, the skill tells Claude to create it.